Priya leads a support team at a software firm on a Claude Team plan. She notices that Claude seems to follow a company-wide style in everyone's chats and wants to read those rules and adjust one line, but she has no way to see them. The rules are organization instructions, the custom instructions Claude follows across an organization in chat, Claude Cowork, and Claude Code. They are available to Owners and Primary Owners on Team and Enterprise plans. Configuring them takes at least the Owner role, and only Owners and above can view or edit them. Since Priya's role is below Owner, she should send her proposed wording to an Owner or Primary Owner, who can update the text in the Organization instructions section and click "Save changes."